**`binary` vs `ubinary` in Voyage AI's `output_dtype`: what's the difference, and how long is the array for a 2048-dim embedding?**

The array holds 256 integers with either value, because the returned list is 1/8 of the embedding's actual dimension. Both options quantize every embedding value to a single bit and pack those bits into 8-bit integers, so eight dimensions share one list element.

They differ in the integer type. With `ubinary` you get unsigned `uint8` values, the direct reading of the packed bits. With `binary` you get signed `int8` values produced by the offset binary method: bits that read as 77 unsigned come back as 77 - 128 = -51. Only supported Voyage AI models accept these data types, so check yours before sizing storage for a Claude retrieval index.